The assessment prompt is where a Claude content moderation system starts, because Claude has to interpret the application's moderation requirements correctly and the prompt is what defines them. Anthropic's Python examples place the content under review inside `<message>` tags and list the unsafe categories inside `<categories>` tags, one category per line. This excerpt shows that part of the prompt:

```python
unsafe_category_str = "\n".join(unsafe_categories)

assessment_prompt = f"""
Message:
<message>{message}</message>

Unsafe Categories:
<categories>
{unsafe_category_str}
</categories>
"""
```